**Our service calls `claude-sonnet-5-5` and someone noticed the word "legacy" next to it. Is it about to be shut off?**

Legacy doesn't mean switched off. Claude Sonnet 5.5 has the status Active (legacy), so the model is still available and `claude-sonnet-5-5` remains its model ID on the Claude API. It was released on September 28, 2026, and its retirement will come no sooner than September 28, 2027. That date is the earliest possible one, not a scheduled shutdown. The label reflects that a newer model, Claude Sonnet 5.6, is now the current Sonnet model. You have time to plan, but you should consider migrating to Claude Sonnet 5.6.